The `activate` subcommand of `ant profile` takes a profile name and makes that profile the default for `ant`, the Anthropic CLI for the Claude API. A profile is a saved login, typically one per workspace. An exported `ANTHROPIC_API_KEY` or `ANTHROPIC_AUTH_TOKEN` still outranks the default profile, so `ant auth status` is a useful follow-up that shows which credential source won.

```sh
ant profile activate <name>
ant auth status
```